**Q: I'd like timed captions from my Zoom meetings. Where does the caption file come from, and how do I turn it into something usable?**

According to the partner-built Zoom plugin in Anthropic's knowledge-work-plugins repository, the VTT file, a WebVTT caption file, comes with the `recording.completed` webhook. The plugin's Recording & Transcription guide parses it with a simple function:

```javascript
function parseVTT(vttContent) {
  const lines = vttContent.split('\n');
  const cues = [];
  let currentCue = null;

  for (const line of lines) {
    if (line.includes('-->')) {
      const [start, end] = line.split(' --> ');
      currentCue = { start, end, text: '' };
    } else if (currentCue && line.trim()) {
      currentCue.text += line + ' ';
    } else if (currentCue && !line.trim()) {
      cues.push(currentCue);
      currentCue = null;
    }
  }

  return cues;
}
```

`parseVTT` splits the content into lines. Each line containing `-->` starts a cue, a piece of text with `start` and `end` times. Non-empty lines that follow are appended to the cue's text, and a blank line closes the cue.